Supporting engineering teams and raising productivity was the reason a European digital bank was integrating Claude Code. For complex scenarios, the same bank intended to be an early adopter of Anthropic's most advanced offerings, naming new versions of Claude and the Agent SDK. Anthropic's customer story attributes both the ongoing integration and the plan to N26.